**People keep mentioning an "agent loop" for Claude's computer use. What is it, and how does my code know when to stop?**

The agent loop is the exchange that repeats between Claude and your application with no new input from the user. With the `computer_toolset_20260801` toolset, Claude replies with tool use requests, your code runs them on your desktop environment, you send the results in a new `user` message, and you call the Messages API again.

The signal to watch is `stop_reason`. After studying the results, Claude decides whether more desktop actions are needed. If they are, the next response again has `stop_reason` set to `tool_use`, and you do another round. Once the task is complete, Claude answers the user with a text response instead, and the loop ends there.